A freelancer builds a menu-engineering tool for restaurant groups, in which several agents analyze dishes together. Her prototype runs on the Claude API, and two clients prefer their own clouds: one Google Cloud, the other Amazon Bedrock.

Multiagent orchestration in Claude Managed Agents is in beta, with the beta header `managed-agents-2026-04-01`, on four platforms:

- Claude API
- Claude Platform on AWS
- Claude Models on Google Cloud (Anthropic managed)
- Amazon Bedrock

The Bedrock client needs a second look. On that platform the `multiagent` block of the agent's definition takes only the `coordinator` type. The `multiagent_20261001` type, which lets an agent combine subagents, dynamic workflows and an advisor, is not available there, and neither are advisor models. If the prototype uses `"type": "multiagent_20261001"`, that definition can't be carried to Bedrock unchanged. Claude Platform on AWS is a separate entry from Bedrock and carries no such note.